A junior developer has three small frustrations in his first week. He wants to manage what his coding assistant is permitted to use, he struggles to spot a one-word change in a long line, and he half-remembers command names.

Claude Code 0.2.26 had something for each. In Claude Code, Anthropic's agentic coding tool for the terminal, a new command managed tool permissions:

```
/approved-tools
```

The release also added word-level diff display for improved code readability, so a diff, the view of what changed, showed differences word by word. Third came fuzzy matching for slash commands, the commands typed with a leading `/`, which meant an inexact name could still match. An earlier version, 0.2.21, had already listed "Fuzzy matching for /commands" in the changelog.